Before work starts on a custom Zoom video session app for Android, four things need to be in place. The tooling is Android Studio plus a supported Gradle/AGP stack, and the SDK itself comes as the package `mobilertc.aar`. A backend endpoint must exist to generate the Video SDK JWT, the token used to join sessions. The app also needs a permissions flow for the camera and microphone, including runtime handling. These are the prerequisites given by the Android Video SDK skill in the Zoom plugin for Claude.